**Quarterly review checklist for Claude Platform workspace limits**

Use this list once for each workspace, the unit that holds one project's, environment's or team's Claude API usage.

**Throughput**

- [ ] Open Rate limits in the Claude Console (`platform.claude.com/spending/rate-limits`) and select the workspace in the **Workspace** dropdown.
- [ ] For each model in use, consider requests per minute, input tokens per minute and output tokens per minute. Click **Edit** next to the model to change a value.
- [ ] If there are many workspaces, pull the numbers with the Rate Limits API, which reads organization and workspace rate limits and can set the workspace ones.
- [ ] Flag any workspace value that is higher than the organization's. The API stores such a value but enforces whichever of the two is lower, so the stored number overstates what the workspace gets.
- [ ] Add up the workspace limits. A total above the organization's limit is permitted, and the organization-wide limit is enforced anyway. Tell the workspace owners if they assumed they could all peak together.

**Spending**

- [ ] Visit `platform.claude.com/spending/spend-limits` and choose the workspace from the dropdown under **Workspace limits**.
- [ ] Check **Monthly spend limit**, and click **Set limit** or **Adjust limit** beside it if the amount needs work.
- [ ] Skip that step for the default workspace on Claude Models on Google Cloud (Anthropic managed) or Claude Platform on AWS, where a spend limit is unavailable.
- [ ] Elsewhere, treat a default-workspace spend limit as partial, since it might not count or stop some usage that the organization's spend limit does cover.
- [ ] If Anthropic bills the organization directly, review the alert amount. **Add notification** or **Edit**, next to **Email notifications**, sets the spending level that triggers an email.